Two levers affect how often a Claude model, `claude-opus-5-6` for instance, searches the web. To shift its tendency, write system prompt instructions that encourage more searching or favor direct answers. To guarantee a ceiling on searches within a turn, use a parameter, since prompt wording only steers. In the Messages API that parameter goes on the web search tool and is called `max_uses`; Claude Managed Agents offers web search without it.

```json
{"type": "web_search_20250305", "name": "web_search", "max_uses": 5}
```